Dev copied a coworker's issue-triage helper onto his own machine, and Claude Code refuses to run it with "Agent would be spawned with zero tools". The helper is a subagent, and none of the entries in its `tools` list matches a usable tool in his session: one is misspelled, and another is `mcp__github__*`, although he has no GitHub MCP server connected.

He has three ways to repair the definition:

* Check each entry the error names against the tools available to subagents and correct it.
* Remove entries for tools his session lacks, such as MCP tools from a server that isn't connected.
* Delete the `tools` field entirely, which gives the subagent every tool available to subagents.

Dev wants the helper to stay narrow, so he fixes the spelling and drops the GitHub entry.